A history teacher named Kwame is reworking a slide deck for next week's lesson. He keeps one browser tab for the slides and another for his chat with Claude, and he loses his place each time he switches. He would like Claude visible while the slides stay on screen.

The Claude for Google Workspace add-on is arranged this way. It opens Claude in a sidebar, a panel that sits next to the user's Google doc, sheet, or slide deck. For Kwame, the deck remains open in Google Slides and Claude appears beside it. The same layout applies when he writes a handout in Google Docs or plans the term in Google Sheets. Anthropic announced the add-on on October 6, 2026 as a public beta on all paid plans, so Kwame needs a paid Claude plan to use it.